**Q: Under `limited` networking, can I let `web_fetch` read a site while keeping the sandbox away from it? Maybe through `allow_mcp_servers`?**

No. Since October 7, 2026, in a Claude Managed Agents cloud environment with `limited` networking, the `web_search` and `web_fetch` tools reach a host only if `allowed_hosts` matches it, and adding a host to that list also opens it to the sandbox. Consider both effects before adding an entry.

The `allow_mcp_servers` setting isn't a way around this, and neither is `allow_package_managers`: they add no hosts for the two web tools. If the agent has to fetch pages from `docs.example.com`, for instance, `allowed_hosts` needs an entry that matches that host.